`allowed_callers` on a computer use or browser use toolset entry in the Claude Messages API accepts one value only, `["direct"]`. Listing a code execution caller returns an `invalid_request_error`, so programmatic tool calling isn't available for these toolsets. The field is optional, as are `configs` and `cache_control`, the two used here:

```json
{
  "type": "browser_toolset_20260801",
  "configs": {
    "javascript_exec": { "enabled": true }
  },
  "cache_control": { "type": "ephemeral" }
}
```